The head of research operations at a brokerage has a new skill that she wants some of her staff to receive through the Claude add-in in Office. She asks the platform team where it has to be listed before anyone can be given it.

The team runs the Python reference bootstrap server from Anthropic's `anthropics/financial-services` repository (`claude-for-msft-365-install/examples/python-bootstrap`). In its `config.py`, two entries hold the full catalog of what can be handed out to employees: `SKILLS` for skills and `MCP_SERVERS` for MCP servers.

The team edits `SKILLS` to include her skill, and would edit `MCP_SERVERS` in the same way for a new server. Which employees actually receive an item is decided by `RULES`, a first-match table in the same file. The `/bootstrap` endpoint then returns each caller's `skills` and `mcp_servers`.